**Scan messages for MCP skills in Claude Code**

`scan of this skill has no result yet` is a message that Claude Code can show for a skill from a Model Context Protocol (MCP) connector. Try again in a minute, then once more after 15 minutes. Should the message remain, ask the connector's provider to look for causes, one example being a `.zip` archive, which is unsupported in these skills. The separate message `scan stopped this version` should be reported to the connector's provider.